**I hold several patents. How far does the patent grant in Anthropic's k12-teacher-skills CLA reach?**

Section 3 of the k12-teacher-skills Individual Contributor License Agreement (CLA) v2.2 limits the grant to certain claims. It applies only to patent claims licensable by you that are necessarily infringed by your Contribution(s) alone, or by their combination with the Work to which they were submitted. "Work" means the products owned or managed by Anthropic, PBC. For those claims, you grant Anthropic and recipients of software it distributes a perpetual, worldwide, non-exclusive, no-charge, royalty-free patent license to make, have made, use, offer to sell, sell, import and otherwise transfer the Work. The license is irrevocable "except as stated in this section," which refers to section 3 itself and its rule on patent litigation.